**Q: How do I tell who a row in `anthropic_effective_spend_limits` belongs to?**

Look at `items.actor`. In this data source of the Anthropic Terraform provider, the actor holds one of two nested attributes. The first, `scoped_api_key_actor`, has a single string field, `scoped_api_key_id`. The second, `user_actor`, describes a user with four fields: `deleted` (Boolean), `email_address` (String), `name` (String) and `user_id` (String), which is the user's tagged ID. All of these are read-only. Since a row can carry either kind of actor, a configuration that reads `user_actor` fields should allow for rows whose actor is a `scoped_api_key_actor`.